**Counting and timing tool use per task**

To find out how many times an agent invoked a given tool during an evaluation task, and how long each invocation ran, look for the JSON object keyed by tool name. A `count` of 10 comes with a `durations` list of ten values, one for each call. The agent loop tracks these metrics in this structure:

```python
tool_metrics = {}  # {tool_name: {"count": N, "durations": [X1, X2, ...]}}
```

In the report of the Claude Cookbook's Python "Tool evaluation" notebook, dated September 10, 2025, this data appears under the label Tool Calls.